Volunteers at a community theater use a rehearsal assistant that answers questions about the current script. The stage manager has an account that can see and download the stored script. When the playwright sends a new draft, her attempt to add it fails, and so does her attempt to remove the old one.

Her account holds `roles/claude.viewer`, the read-only role of Claude Models on Google Cloud (Anthropic managed). Adding and removing files need permissions that this role lacks. Uploading with `POST /v1/files` requires `files.create`, and removing with `DELETE /v1/files/{file_id}` requires `files.delete`. Without them, Google Cloud returns HTTP 403.

Of the three predefined roles, `roles/claude.user` and `roles/claude.admin` include both permissions. The assistant's developer grants `roles/claude.user` on the Google Cloud project. That role also brings every other permission on workspace resources, such as sending messages with `messages.create`.